On its first trial run, a bicycle-shop inventory product can't be linked. The developer's colleague holds the Billing role in the Claude organization that plays the customer, yet the brand-new app won't link for her.

The role is right, but the app hasn't gone live. With Linked billing, a feature of Claude Platform OAuth (in beta), only an OAuth app's test users can link it until the app is live. The person who approves for the test customer has to be added as a test user first.

The working order is:

1. Set up the app.
2. Add the test customer's approver as a test user.
3. Link and bill the test customer.
4. Test and publish the app.

The approver still needs the Admin or Billing role in the customer's organization.